**Why Remote Control can stay blocked after it is re-allowed**

About once an hour, an open Claude Code session fetches the organization's policy. Until the machine has the updated version, an attempt to turn Remote Control back on may be refused with `Remote Control is disabled by your organization's policy`, even though the organization already permits it. The attempt has to be manual, since nothing reconnects automatically: type `/remote-control` in the session, or start `claude remote-control` from the shell. This applies after phone or browser access was cut with "Remote Control was turned off by your organization's policy".